Turns that run longer or shorter after a switch from Claude Sonnet 5 to Claude Sonnet 5.5 point to a setting worth retesting: effort. A level carried over from the older model yields a different amount of thinking on the newer one, because the levels are recalibrated. Since effort is the primary control on thinking, and thereby on how good, how fast, and how expensive responses are, developers should test the levels again against their own evals and not copy the previous value.